**Q: The agent in the email-agent demo (anthropics/claude-agent-sdk-demos) keeps generating new action buttons as conversations go on. Am I supposed to keep all of those around forever?**

No. The demo's v2 actions design recommends pruning old action instances periodically as resource cleanup. An instance is what the chat agent creates during a conversation when it fills a template with precise parameters. It gets its own `instanceId`, is tied to a `sessionId`, records a `createdAt` time, and is rendered as a clickable button.

The cleanup advice concerns these instances. They are distinct from the action templates, which are the TypeScript files in `agent/custom_scripts/actions/` that define each operation and that the agent instantiates.